`deniedModels` is a list in the configuration of Claude Desktop on third-party (3P), version 20.10192.0 or later, that turns off individual Claude models. Every model it doesn't cover stays available, including models the provider adds later. This example turns off every Opus model:

```json
{
  "deniedModels": ["opus"]
}
```

Because an earlier version of the app doesn't recognize `deniedModels`, administrators should update their devices before adding the key.